# How to List Every Organization with the Claude Compliance API

This procedure retrieves all the organizations that a Compliance Access Key covers. The key needs the `read:compliance_org_data` scope.

**1. Request the first page.**

```bash
curl --fail-with-body -sS \
  "https://api.anthropic.com/v1/compliance/organizations" \
  -H "x-api-key: $ANTHROPIC_COMPLIANCE_ACCESS_KEY" \
  -H "anthropic-version: 2026-10-21"
```

**2. Read the records.** The `data` array is ordered by `created_at`, oldest first, and sits beside the `has_more` and `next_page` fields. One record looks like this:

```json
{
  "uuid": "91012d09-e48b-438e-a489-1bebfd8fa6f9",
  "name": "Acme Engineering",
  "created_at": "2025-06-01T10:00:00Z",
  "organization_type": "claude_enterprise"
}
```

**3. Fetch the remaining pages.** While `has_more` is `true`, send the request again with the `page` query parameter set to the `next_page` token, exactly as received. The `before_id` and `after_id` cursors belong to the Compliance API's Activity Feed; directory endpoints use the token instead.

**4. Classify each organization.** The value `claude_enterprise` in `organization_type` means a claude.ai organization on the Enterprise plan, `claude_team` means one on the Team plan, and `claude_platform` means a Claude Console organization. Any other kind, such as a claude.ai organization on a different plan, has `null`. Handle an unfamiliar value the same way as `null`, because Anthropic can add values.

**5. Store the `uuid`.** It is the canonical identifier for later lookups. Use it as the `{org_uuid}` path parameter on per-organization endpoints such as `/v1/compliance/organizations/{org_uuid}/users`. It also equals `organization_uuid` on Activity Feed, chat, project, and session records, so those records join to it directly.